Why would a write request carrying a valid per-session `secret` (`Secret` in C# and Go) be rejected by the memory store endpoints? For a self-hosted Claude Managed Agents session (beta), one cause is that the store was attached with `read_only` access. That same setting explains two related behaviors: nothing in the store's directory gets uploaded by the worker, and the worker's `edit` and `write` tools decline to write there. These blocks leave a gap, because a `bash` command can still change the files on local disk.